# Configuration review: a draft MDM profile for Claude Desktop on 3P

The draft below describes settings for a Windows fleet moving from Claude Enterprise to Claude Desktop on 3P, where inference runs through the organization's cloud provider and settings arrive by MDM.

| Item | Draft |
|---|---|
| `autoModeEnabled` | Not set, with the note "Auto mode is not wanted" |
| Legal hold | Relies on `sessionRetentionHold` |
| `otlpDesktopLogLevel` | Not set to `info` |
| Import progress | Total number of import events |
| Acceptance test | Configuration window opens read-only |

**Comment 1, Auto mode.** Omitting the key doesn't match the note. New Code sessions normally start in Auto mode, and Code offers it unless `autoModeEnabled` is `false`. Set the value explicitly, before the first user signs in.

**Comment 2, legal hold.** `sessionRetentionHold` stops working on December 17, 2026. For the users on hold, set all three retention periods (chat, Cowork, and Code) to 3650 days.

**Comment 3, log level.** The telemetry event `desktop_claude_ai_import` is logged at info level. It reaches you only when `otlpDesktopLogLevel` is set to `info`.

**Comment 4, the metric.** That event fires for each claude.ai history import, and one person may import several times. A raw total can overstate progress, so count distinct users.

**Comment 5, the acceptance test.** Keep the check, because a read-only in-app configuration window is what MDM delivery should produce. It isn't sufficient on Windows, where a misspelled value locks the window as well. Add a second step: generate the app's diagnostic report, open `managed-config.txt`, and match every value there against what the profile was meant to set.